Claude Desktop 4.23118.0 or later handles some SSH remote session connections from Windows devices without the host's SFTP service for image and document previews, file attachments, the Changes pane, plugins copied from the device, and file downloads. On those connections, turning SFTP off or having it break doesn't stop the features right away. They can keep working for up to seven days afterward, and for longer on a connection that stays open.